To carry a reader from a company's origins to its present, an equity research initiation report can tell the founding story first (the founders, the date, the reason and the initial vision), then list milestones by year, such as funding rounds, launches, partnerships and expansion into new geographies. A major strategic shift is described only where one applies, and the account ends with today's position, recent developments and strategy. This four-part order is Company History in the initiating-coverage skill's report template, found in Anthropic's anthropics/financial-services repository.